**Q: Our LLM gateway rejects anything over 200K tokens, and my long Claude Code sessions keep hitting that wall. Shouldn't Claude Code notice the limit by itself?**

It can't. Claude Code has no way to detect a lower context limit enforced by the gateway or by the server behind it. With `ANTHROPIC_BASE_URL` pointing at a gateway, it gives each recognized model the window that model has on the Anthropic API, which is 1 million tokens for models such as Opus 4.7 and later.

The fix is to set the auto-compact window, which is how full the context can get before Claude Code compacts the conversation. Set it in the environment that starts Claude Code:

```bash
export CLAUDE_CODE_AUTO_COMPACT_WINDOW=200000
```

Sessions on every model then compact at that 200K boundary.